A contractor joined a new client and tried to start Claude Code on the laptop they had configured. It would not start. He was still signed in with the account from his previous client's organization.

The client's admins had set `forceLoginOrgUUID` together with `forceRemoteSettingsRefresh`. Claude Code 2.1.354 (December 21, 2026) changed `forceLoginOrgUUID` so that, when `forceRemoteSettingsRefresh` is also in use, some sessions with a login from another organization no longer start.

Reinstalling is unnecessary. The fix is to sign out and sign in again:

```bash
claude auth logout
claude auth login
```

At the second step he logs in with the account that belongs to the client's organization. Admins who use both settings can hand these two commands to anyone who arrives with a login from elsewhere and reports that a session refuses to start.